**Which local settings file does `resolveSettings()` read?**

*I call `resolveSettings()` from the Agent SDK in a subdirectory of a git repo. Does it pick up `.claude/settings.local.json` from the repository root the way a Claude Code session does?*

It doesn't. The Agent SDK's `resolveSettings()` helper reads `.claude/settings.local.json` from the starting directory.

Claude Code itself, when started in a subdirectory of a git repository, generally reads and writes that personal project settings file at the repository root, with exceptions such as Windows or a root that is your home directory. The helper and a Claude Code session started in the same subdirectory can therefore be looking at different files. If the helper misses a local setting you expected, check whether the file exists in the starting directory.